**stub plugin: deletion tools**

stub, an accounting plugin in the Claude marketplace, lists ten tools whose names begin with `delete`:

```
delete_client
delete_clients_bulk
delete_document
delete_document_line
delete_expense
delete_income
delete_journal_entry
delete_message
delete_product
delete_supplier
```

Clients have both a singular tool and a bulk one. Documents also appear twice, with `delete_document` for the document and `delete_document_line` for a line. The remaining six names refer to an expense, income, a journal entry, a message, a product and a supplier.